**Five beliefs about EFS platforms on Amazon Bedrock, corrected**

Enterprise Frontier Safeguards (EFS) keeps retained prompts and responses in customer-controlled storage. A platform is a company that serves Claude to its own end customers through Amazon Bedrock.

*"Hosting the bucket is purely a storage job."* The party that holds an eligible end customer's S3 bucket and KMS key also reviews Safety Cases. The platform picks the holder, customer by customer.

*"A BAA with our cloud provider clears PHI traffic."* It doesn't. EFS must not be used for traffic that includes protected health information (PHI), even under a Business Associate Agreement (BAA) with the cloud provider. A BAA with Anthropic has a different effect: EFS is not currently available to that company's organization on this platform.

*"If we link the wrong organization, we'll undo it ourselves."* After the Verification Portal links an AWS account to an Anthropic organization, the applicant can't unlink it. Sign in to the organization that will hold your user profiles, which identify end customers to Anthropic, before you link the account, apply, and accept the EFS terms for customer use.

*"Submitting the application makes us approved."* Anthropic reviews it first. Approval shows as the status `eligible` in the output of this command:

```bash
aws bedrock get-trusted-access-program \
  --program-identifier anthropic-efs-platform \
  --region us-east-1
```

*"Enabling EFS account-wide saves per-customer work."* EFS belongs only on the Bedrock projects of eligible end customers, and the platform attests to each customer's eligibility separately. Enabling it for the whole account or AWS Organization defeats that isolation, and requests that don't name a linked project can then fail with a 400 error.